The legal-builder-hub cold-start-interview skill in anthropics/claude-for-legal records freshness thresholds, the maximum age of bundled reference material before a reminder, in the user's practice profile. They go under a `## Freshness reminders` heading, placed in this order among its neighbors:

```markdown
## Sources I trust
## Freshness reminders
## Installed starter pack
```

If the user gave tighter numbers, those are written in place of the defaults. If the user says "use defaults," the default table is written as is.